An API reference for the DynamicWhere.ex .NET library and its Policies packages reaches Claude in the form of a skill. It ships inside the DynamicWhere.ex plugin on the Claude marketplace, where it is the single item listed among the plugin's contents. That skill is named `dynamicwhere`, written in lowercase and without the ".ex" suffix.